A Claude Code session can lack the built-in chart-drawing tool because it falls short of a requirement. Three things are worth checking: whether you signed in with a claude.ai subscription, whether your version is recent enough (v2.1.321 at minimum, v2.1.326 on Team and Enterprise), and whether you are on macOS or on Linux outside WSL. These are examples of the requirements and may not be all of them. The feature comes from a mod, a plugin whose handlers run inside Claude Code, and the symptom is that `/plugin` shows no match for `cc-plugin-easel`.